Delivered packages raise a high-priority notification in the Claude Agent SDK email agent demo, whereas a package that is shipped or out for delivery raises a normal one. The TypeScript expression behind this is `priority: status === "delivered" ? "high" : "normal"`, passed as an option to `context.notify`. The alert text states the status, adds "via" and the carrier's name only if the carrier was identified, and ends with the email's subject. The listener (event-triggered script) responsible is the Package Tracking Watcher.